**One refusal and now every follow-up in the chat is refused too**

A Claude response got stopped mid-stream with `stop_reason` `"refusal"`. Fine, but the user then asked something else in the same thread and that was refused as well, and so was the next message. I thought each new message got a clean slate?

**Answer:** It doesn't while the declined turn is still in the history that you send. A turn stopped by a streaming refusal, meaning a safety classifier ended the response for a possible policy violation, affects the rest of the conversation. As long as that turn remains, later requests to the same Claude model keep getting refusals. Remove the declined turn from your conversation history before sending the user's next message.